**I just installed the Elixir LS plugin in Claude Code. My understanding is that I don't need to start anything by hand each session and it just kicks in. Correct?**

Correct. Once installed, the Elixir LS plugin activates automatically when you work with Elixir files. ElixirLS, the language server that the plugin integrates with Claude Code, runs in the background. According to the plugin's marketplace listing, that background server gives Claude deeper insight into your code structure, types and potential issues. The plugin's prerequisites still apply: Elixir and Erlang must be installed, and ElixirLS can be installed via Homebrew, Nix or from source.